**What is spend_summary on a spend limit increase request?**

*"There's a nested blob in the deny response full of amounts and scopes. What am I looking at?"*

That is `spend_summary`, a field of the `BetaSpendLimitIncreaseRequest` object in the Claude API's beta organization API. It holds either a `BetaSpendSummary` object or `null`. A `BetaSpendSummary` is a per-member row of the effective-limit report, the report served by `GET /spend_limits/effective`.

The row carries nine fields: `actor`, `amount`, `auto_raise`, `currency`, `period`, `period_to_date_spend`, `scope`, `source` and `spend_limit_id`. Because the whole field may be `null`, check that it is present before your code reads anything inside it.